Meeting scope and attribution separate two tokens that a Zoom Meeting SDK bot can use to join, according to the bot-authentication reference of the partner-built Zoom plugin in anthropics/knowledge-work-plugins. One token covers any meeting and offers only generic authentication; that is the ZAK (Zoom Access Key) token. The other is restricted to a specific meeting ID and attributes the bot to a particular attending user, and that one is the OBF (On-Behalf-Of) token.